**`POST /v1/organizations/workspaces/{workspace_id}` for an EFS bucket**

`POST /v1/organizations/workspaces/{workspace_id}` is the Claude Admin API workspace update that attaches an activated Google Cloud Storage bucket for Enterprise Frontier Safeguards (EFS, beta). Set `inference_data_privacy.safeguards_storage`, the Console's **Sealed Safety Data storage**, to type `external` with the bucket's External Storage `id`. In Python:

```python
client = anthropic.Anthropic()

workspace = client.beta.organization.workspaces.update(
    "wrkspc_01AbCdEfGhJkLmNpQrStUvWx",
    inference_data_privacy={
        "safeguards_storage": {
            "type": "external",
            "external_storage_id": "estrg_01SDCCSbTxrXDpWc1phhtcfK",
        },
        "human_review": {"type": "disabled"},
    },
    betas=["efs-2026-10-01"],
)
```

The bucket's status becomes `active`. The effect isn't immediate, so confirm that objects arrive before sending traffic that must be stored there.